**Test plan: moving Claude Managed Agents memory store calls to `agent-memory-2026-07-22`**

A memory store in Claude Managed Agents holds memories that are listed with `GET /v1/memory_stores/{memory_store_id}/memories`. The `agent-memory-2026-07-22` beta header, added on July 2, 2026, changed that call. Each test states the behavior announced that day.

*Precondition.* Record the SDK version under test. Python 0.116.0, TypeScript 0.110.0, Go 1.56.0, Java 2.48.0, Ruby 1.55.0, PHP 0.36.0, C# 12.35.0 and CLI 1.16.0 sent the new header on all memory store calls instead of `managed-agents-2026-04-01`.

| Test | Input | Expected result |
|---|---|---|
| Header conflict | Both beta values on one memory store request | `400` error |
| Sorting | `order_by` and `order` supplied | Both ignored; stable, server-defined order |
| Valid depth | `depth` of `0`, of `1`, or omitted | Accepted |
| Invalid depth | `depth=2` | `400` error |
| Segment match | `path_prefix=/team/` with memories under `/team/` and `/teammates/` | Only the `/team/` memories match |
| Old cursor | A page cursor issued without the header | Not valid; paging restarts at the first page |

*Static checks.* Search the code for explicit `betas` arguments on memory store calls, and confirm that the old value was replaced and that no second value was appended. Confirm also that every `path_prefix` ends with `/`, which the header required; prefixes written for substring matching need rewriting, because matching moved to whole path segments.

*Note on rollback.* Reverting to `managed-agents-2026-04-01` offered only a short delay: that header was set to adopt the same list behavior on July 22, 2026.